**Privacy.com in the Claude marketplace**

Privacy.com is a plugin listed in the Claude marketplace at claude.com/marketplace/plugins/privacy. Its one-line summary reads "Manage virtual cards and track your spending patterns," and both of those jobs are done directly from Claude. The marketplace page carries an "Add to Claude" link for the plugin.

Card creation is the first capability that the listing names. A user can make new virtual cards of two types, which the listing calls Merchant-Locked and Single-Use. The second capability covers cards that already exist: their settings can be managed in bulk from Claude. Spending visibility is the third, since the plugin also lets a user follow their spending patterns.

In the listing's own words, the plugin is "an AI-powered virtual card agent that helps you make changes programmatically and at scale." The listing ties that description to a stated benefit, which is deeper control over payments, and it gives three features as examples of that control:

- spend limits
- card pausing
- card closing

Taken together, these capabilities cover several points in the life of a virtual card. A Merchant-Locked or Single-Use card is created, its settings are managed along with those of other cards, a spend limit can be applied, and the card can be paused or closed. The claims about scale and deeper control are the listing's characterization of the plugin.